**The reason `Your organization requires approval for this tool`**

A tool call that shows up in a Claude Agent SDK app with the reason `Your organization requires approval for this tool` comes from a connector tool that the organization set to `ask`. The app has to respond to it, since an allow rule won't. Two other kinds of call are treated alike: `AskUserQuestion`, and MCP tools carrying the `_meta["anthropic/requiresUserInteraction"]` mark. As long as the permission mode isn't `dontAsk`, the place to answer all three is the `canUseTool` callback.